**Telemetry & updates page**

**Telemetry & updates** is a page of the Enterprise Admin Console for Claude Desktop 3P, under **Organization settings > Desktop 3P**. It controls telemetry to Anthropic, which is on by default. The page also covers usage analytics, OpenTelemetry export, update policy, the relaunch window and re-check interval, and audit log export.